**Comparison: capacity constraints and service incidents in Claude**

Two system-wide conditions can keep Claude from answering, and they call for different responses.

| | Capacity constraint | Service incident |
|---|---|---|
| What it is | High demand on Claude's infrastructure across all users | A disruption that leaves Claude unavailable or significantly degraded for all or most users |
| State of the system | Functioning normally while managing load | An actual technical problem |
| On the status page | No | Yes, once confirmed |
| What to do | Try again in a few minutes | Follow updates at status.claude.com |

A capacity constraint may announce itself in the chat with this text: "Due to unexpected capacity constraints, Claude is unable to respond to your message. Please try again soon." The situation is not an outage. It is temporary, and it typically clears as demand patterns shift over the course of the day.

Because capacity issues are ordinary load management, they never appear on the status page. A user who sees the capacity message and then finds nothing posted at status.claude.com has not found a contradiction, since that page was never going to list the problem.

Service incidents are what the status page is for. When one is confirmed, status.claude.com carries real-time updates on three things: the scope of the incident, its impact, and progress on resolving it.

In practice, a person who receives the capacity message can resend after a few minutes. A person who suspects that Claude is down or badly degraded for most users should check status.claude.com for a confirmed incident.